The Claude Cookbook RAG guide, published July 2, 2024, reports the performance of its Retrieval Augmented Generation system with five metrics. Four are averages: average precision, average recall, average F1 score and average Mean Reciprocal Rank (MRR). The fifth is end-to-end accuracy, given as a percentage. Each metric is shown for a basic RAG pipeline and again after targeted improvements.